**Are environment reads cheaper than environment creates, like with sessions?**

*For sessions I know creates have one budget and everything else a bigger one.*

Environments don't have that split. In Claude Managed Agents (beta) they form their own rate limit group, and it covers all operations: create, retrieve, update, list and the rest share 60 requests per minute per organization, with at most 5 concurrent.

The concurrency cap is particular to this group. Agents, Sessions and Vaults have per-minute limits (300 for creates, 600 for other operations) and list no maximum concurrency. If you call `client.beta.environments.retrieve` from parallel Python or TypeScript workers, keep no more than 5 requests in flight and stay within 60 a minute across the organization.